**Troubleshooting: no JWT-SVID is available in a Kubernetes pod that calls the Claude API**

*Symptom.* A team is setting up Workload Identity Federation (WIF), the Claude Platform feature that lets a workload authenticate to the Claude API with a short-lived identity token from the team's own identity provider. They chose the SPIFFE route. SPIFFE is the CNCF standard for workload identity, SPIRE is its open-source reference implementation, and a JWT-SVID is the signed JSON Web Token that SPIRE issues. Inside the pod, this command produces no token:

```bash
spire-agent api fetch jwt \
  -audience https://api.anthropic.com \
  -socketPath /run/spire/sockets/agent.sock \
  -output json
```

*First check: does the cluster run SPIRE?*

**If it does,** look at where the command ran. The SPIFFE Workload API attests the calling process. The pod must satisfy the selectors of its registration entry and have the agent socket mounted, and `kubectl exec` is one way to run the command there. An unattested host shell gets `no identity issued`, the most common failure when verifying a SPIRE setup.

**If it does not,** there is no SPIRE Agent to answer the request. Installing SPIRE is not a precondition for WIF. A Kubernetes cluster without SPIRE can present its native projected service-account tokens in place of SPIFFE JWT-SVIDs.

*Resolution for a cluster without SPIRE.* Stop debugging the agent socket and switch to the Kubernetes setup for WIF. That route is meant for self-managed Kubernetes clusters, whose workloads authenticate to the Claude API with projected service account tokens. The team still gets what it wanted from WIF, a short-lived identity token issued by its own infrastructure, and only the kind of token changes.